**What do I actually edit to configure a Claude Enterprise MCP tunnel?**

*I just inherited ours and I'm new to it. I see a few OAuth fields on the connector in claude.ai. Is that the tunnel's config?*

Those fields are something else. The tunnel itself is configured through proxy settings and chart values, which the Configuration reference for Claude Enterprise MCP tunnels covers. A tunnel is set up with Helm or with Docker Compose.

What you found is **Tunnel OAuth configuration**, a connector setting that holds OAuth URLs such as the token endpoint. An Owner enters those values when adding the connector, and they are fixed afterward. OAuth sign-in through the tunnel requires a running tunnel with a configuration that you can edit and a route to the MCP server.